Pairing and walkthroughs are an optional activity for a Claude Code champion, the engineer who supports a team's adoption of Claude Code. The champion reserves them for colleagues who are genuinely blocked and offers the Quickstart link before scheduling any time. The budget for this activity is 0–30 minutes per week, which fits a role meant to multiply existing work and not to add a support responsibility.